**I think Claude Code has a bug on Windows. My plugin hook gets `C:/Users/you/...` for `${CLAUDE_PLUGIN_ROOT}` when I expected `C:\Users\you\...`. Should I report it?**

That behavior is deliberate. On a Windows machine with Git Bash installed, a shell-form plugin hook runs through Git Bash by default. Bash treats a backslash as an escape character, so for a hook that goes through Git Bash, Claude Code hands over the `${CLAUDE_PLUGIN_ROOT}` path with forward slashes to keep it intact.

The forward-slash form is accepted by Bash builtins, by MSYS tools, and by native Windows binaries. What breaks is a script written to expect backslashes. Such a script needs a hook form that keeps native paths: an exec-form hook or one with `"shell": "powershell"`.